Running a customer context platform through plain-language requests is the job of one connector in the Claude marketplace. A user describes what is wanted in natural language, and Claude configures and operates the account, from the first configuration steps through deployment. The platform in question is Faraday (https://faraday.ai), and the tool is the Faraday connector. Having a Faraday account is a requirement for using it.